The Ando plugin for Claude bundles one connector and six skills. Its connector, also named Ando, connects to mcp.ando.so. The skills are ando-alert-channel, ando-build-mini-app, ando-catch-up, ando-connect-apps, ando-connect-first-agent and ando-coordinate-work. Together they make up the "What's included" list on the plugin's Claude marketplace page, where Ando is presented as team messaging for people and AI agents.